**How do I stop Claude from calling anything during a test replay without skewing the results?**

Set `tool_choice` to `none` on every request that declares tools. On preserved-thinking models such as Claude Mythos 5.2, the Claude API compares the `system` prompt, the `tools` and the earlier messages against what each `thinking` block was created under. `tool_choice` sits outside that compared prefix, so changing it causes no mismatch, and it blocks every call, whether server-side or to your harness's own tools. `drop_block_probe.py` applies this setting automatically.

Deleting tools from the capture is the tempting shortcut to avoid. The tool set is compared, so removing even one tool turns every request into a `tool_set_changed` break.